Multi-agent coordination enables agents to communicate with other agents, and Anthropic's Zero Trust for AI agents guide warns about the trust relationships that come with it. Those relationships let attackers compromise one agent and then pivot through others. By doing so, attackers can potentially reach systems that the initial target couldn't access directly.